**If I typo the URL on a vault credential, Managed Agents refuses to contact the MCP server, doesn't it? That's how I expected to notice.**

You can't count on that. When an MCP server's URL matches no vault credential's `mcp_server_url`, Claude Managed Agents goes ahead and attempts the connection without authentication. Suppose the agent declares this server:

```json
{
  "mcp_servers": [
    { "type": "url", "name": "linear", "url": "https://mcp.linear.app/mcp" }
  ]
}
```

If the credential says `https://mcp.linear.app/mpc`, the paths differ, no token is injected, and the attempt reaches Linear with no credentials. Compare the two URLs yourself. Host casing, an explicit default port and a trailing slash are normalized away, while the path, the subdomain and any non-default port must be the same.